**Protecting keys, checking servers, limiting tools**

A client that links Claude to a Model Context Protocol (MCP) server holds a credential, receives data from the server, and runs tools. Each of these has a matching precaution in the Ruby edition of the "Build an MCP client" tutorial. For tools, be cautious with their permissions. For incoming data, validate what the server sends back. For credentials such as the Anthropic API key, the place to keep them securely is the `.env` file.